**With the Conquest MCP Server, Claude is the one doing the financial calculations, right?**

No. According to the Conquest MCP Server listing in the Claude marketplace, the math is done by Strategic Advice Manager®, known as SAM, which is Conquest's AI expert system. The listing ties a specific claim to that arrangement: because SAM does the math, "every number stays explainable and auditable." Claude is where the user works, pulling up plans and exploring SAM's strategies, while the calculations come from Conquest's system.